**The `mode` key in a Claude Approvals policy file**

The `mode` key in `.claude/approvals.yml`, the policy file for the Claude Approvals check on GitHub pull requests, takes one of two values. With `observe`, the check shows what the policy would decide, Claude doesn't approve, and the check normally counts as passing. With `enforce`, the check can block a merge, and Claude can approve where the policy allows it. The default is `enforce`, so a file with no `mode` line is enforced.

```yaml
# .claude/approvals.yml
version: 1
mode: observe
```